**Q: There's a typo in my Claude Data chart title. Do I really have to prompt Claude to fix something that small?**

No. In Claude Data you can click a title, caption, or chart and change it yourself, without asking Claude. Edits you make directly this way appear in the dashboard's version history, which is its record of earlier versions.

The other way to refine your work is to request changes in the chat. Messages such as "Add a filter for region" or "Change this to a weekly view" tell Claude what to adjust. Both methods are available, so click and type for the typo, and use the chat when you'd rather describe the change.